A chief information officer has finished a trial of AI agents and must tell her executive committee whether the next step is another trial or a wider rollout. The 2026 State of AI Agents Report on claude.com found that 88% of organizations expected their AI agent investment to deliver measurable financial impact in the future. Confidence rose with size: 79% of startups and small and medium businesses (SMBs), 87% of mid-market companies and 93% of enterprises agreed.

With 80% also reporting impact already delivered, the report concluded that organizations had moved past the proof-of-concept phase into measurable returns. In its words, the conversation shifted from "should we invest?" to "how do we scale what's working?" It suggests returns compound as organizations deploy agents across more use cases and refine their implementations.